About 24 hours was enough to produce something the company had wanted for years: the typical life of each equipment component before failure. CEO David Humphreys told Anthropic that outside help would have needed months for it. He also described a daily routine that spares plant leaders from digging, in which process data and the shift notes of operators and technicians are read together, meaningful alarms are sorted from the rest, and the top three issues arrive every morning. Both jobs were the work of Claude at TAMKO Building Products.